A yoga studio owner takes class payments through booking software that appears nowhere in her month-end tool's list of supported apps. She asks whether those payments have to stay out of the close.

The month-end-prep skill in Anthropic's small-business plugin calls its named connectors "the tested paths, not a wall." When an owner wants the flow to use a tool that isn't connected or listed, the skill tells Claude to offer `build-connector`. That skill checks the connector directory first and connects through Zapier otherwise. It never hand-builds against a raw API. Once the connection exists, the tool joins month-end-prep like any other optional connector, under the same approval gates. Those gates include never reconciling a month that has been filed and never voiding or modifying a ledger transaction directly.